**A first test from the terminal**

Before he writes any reporting code, Mateo, a data engineer at a university on Claude Enterprise, wants to see real numbers about his organization's chat projects come back. He has a shell open and no script yet.

The quickest check is a curl call to the Get Chat Project Usage endpoint of the Claude API. All of its query parameters are optional, so the minimal call has none:

```bash
curl https://api.anthropic.com/v1/organizations/analytics/apps/chat/projects \
    -H 'anthropic-version: 2026-10-21' \
    -H "Authorization: Bearer $ANTHROPIC_API_KEY"
```

The command consists of the URL and two headers. Mateo first stores his key in the shell variable `ANTHROPIC_API_KEY`. That key must have the `read:analytics` scope, and the organization must be on a Claude Enterprise plan. Once the call works, he can add parameters such as `date` or `limit`.